**Deferring two tools from Python**

Two tools, a weather lookup and a workspace file search, should reach `claude-opus-5-6` only when a request needs them. In the Anthropic Python SDK, each dictionary gets `"defer_loading": True`, and the first entry, left non-deferred, is the Claude API's regex tool search tool that finds them.

```python
client = anthropic.Anthropic()

response = client.messages.create(
    model="claude-opus-5-6",
    max_tokens=2048,
    messages=[{"role": "user", "content": "Find the files that mention invoices."}],
    tools=[
        {"type": "tool_search_tool_regex_20251119", "name": "tool_search_tool_regex"},
        {
            "name": "get_weather",
            "description": "Get the weather at a specific location",
            "input_schema": {
                "type": "object",
                "properties": {"location": {"type": "string"}},
                "required": ["location"],
            },
            "defer_loading": True,
        },
        {
            "name": "search_files",
            "description": "Search through files in the workspace",
            "input_schema": {
                "type": "object",
                "properties": {"query": {"type": "string"}},
                "required": ["query"],
            },
            "defer_loading": True,
        },
    ],
)
```